`mcp-proxy` is the Docker Compose service that runs the proxy in the Claude Platform MCP tunnels quickstart (research preview). Its image is pinned by digest, and it has two read-only mounts: the proxy config at `/etc/mcp-gateway/config.yaml` and the local `./data` directory at `/data`.

```yaml
mcp-proxy:
  image: us-docker.pkg.dev/anthropic-public-registry/images/mcp-proxy@sha256:d243d30642d39857a0579e465cb3b9bf3ae7c1141e83143bb6856777a31467a5
  volumes:
    - ./config/mcp-proxy.yaml:/etc/mcp-gateway/config.yaml:ro
    - ./data:/data:ro
  restart: unless-stopped
```